**A 404 and repeated replays after a summary**

An SDK thread helper that hits a 404 and then resends the whole conversation turn after turn, or gives up on the `thread` parameter, may be reacting to a summary written by the API. The resent conversation contains the summary block with earlier messages in front of it, and the API might not store a conversation of that shape. This sequence follows a response with `stop_reason: "compaction"`. It concerns beta message threads combined with compaction at a token threshold, available on the Claude API, Claude Platform on AWS and Claude in Microsoft Foundry.